A devoted reader, Colleen, spots what she thinks is a favorite novelist's chapter being copied by a Claude user. She wants to help and starts writing a formal complaint to Anthropic in her own name, although she has never had any dealings with the author.

One required part of the claim stands in her way. A written copyright infringement claim to Anthropic must include a statement, made under penalty of perjury, covering two points: that the information in the notice is accurate, and that the person filing is the copyright owner or is authorized to act on the copyright owner's behalf. Colleen is neither the owner nor authorized, so she cannot truthfully make that statement. The novelist could file the notice, as could someone the novelist has authorized to act for her, by Anthropic's online form or by mail to its Copyright Agent.